A customer-support chatbot vendor selects a different back-end account for its OAuth app in the Claude Console. Shortly afterward, one service still charges customers normally while two others have stopped.

The vendor uses Linked billing, a Claude API beta where customers pay for the product's Claude usage through their own Claude organization. Changing the app's operator service account, the non-human account allowed to bill linked customers, splits requests into two groups:

- Requests sent with a customer's access token that the vendor already holds, or sent as the earlier service account, stop billing customers shortly after the change.
- Requests sent as the new operator service account can still bill linked customers.

The second group has an exception. If the vendor turned off operator-only authentication, only customers' own access tokens can bill, so the new account's own credential can't bill either.